`"disabled"` thinking on Claude Opus 5, accepted by the Claude API at `high` effort or lower, has a side effect for tool use. The model can write a tool call into its text where a real call belonged. Two problems follow: the written call never executes, and it remains in the conversation history that later turns see. Replacing the off setting with adaptive thinking and lowering effort is the fix, for example:

```json
"thinking": {"type": "adaptive"},
"output_config": {"effort": "low"}
```